**"Build the judge first" in the Claude Code Migration Kit**

"Build the judge first" is a pre-Step-1 task in Anthropic's Claude Code Migration Kit. The judge is what runs against both the old and new code through the public surface. When too few existing tests survive the language change to be that judge, the feasibility verdict must name this task. It is carried out with `prompts/00b-judge-setup.md`, run between the feasibility gate and Step 1. The report must also sketch the parity scenarios to check against the old code, which become the seed for that prompt.